**Q: Worst mistake the build-connector skill warns about?**

Asking the business owner to paste a password. The build-connector skill in Anthropic's Small Business plugin calls this "the most serious failure in this skill." It gives two reasons. A password typed into a conversation is a credential sitting in a place it was never meant to be, and a password usually grants far more access than the integration needs. The skill's example of the mistake is a message like this one, which Claude is told not to send:

```
What's your ServiceTrade login? I'll set up the connection.
```